At a law-firm software vendor, the contract-review agents name models by one set of IDs, while the internal proxy has its own naming scheme. A developer hunts for an environment variable to translate between the two and finds none.

The translation exists on a self-hosted Claude Managed Agents server, but only in the YAML settings file. With `inference.provider: gateway`, the required `inference.gateway.model_map` maps each model ID that agents can name to the ID that the model gateway, here the vendor's proxy, expects. Put every value in quotes.

```yaml
inference:
  provider: gateway
  gateway:
    model_map:
      MODEL_ID_THAT_AGENTS_NAME: "id-that-the-gateway-expects"
```

Replace both placeholders with real IDs, one line per model. With Docker Compose the file is `compose.config.yaml`, and on Kubernetes it is the `server.config` value of the server Helm chart. Restart the servers after editing it.